`allowManagedModsOnly`, an option of Claude Code's built-in `sec-default` plugin, restricts loading to mods the organization deploys through managed settings and mods built into Claude Code. A hooks module that a person installed, named with `--plugin-dir` or keeps in their mods folder stays out each time it loads or reloads; one already running when the option is set continues until then. The option leaves settings hooks, status lines and `/goal` alone. It also does not cover `claude plugin test`, which runs a mod's tests in an engine of their own and loads nothing into a session.